This scope string contains the ID of Anthropic's connector app:

```text
api://07c030f6-5743-41b7-ba00-0a6e85f37c17/access_as_user offline_access
```

A FedRAMP or GovCloud deployment replaces that ID with the one its Anthropic representative provides. The string is entered as Scope, next to two values from the organization's own Entra tenant: the registered desktop client app's Application (client) ID as Client ID, and the Directory (tenant) ID as Tenant ID. Those three entries complete the **Microsoft 365** template under **Remote templates**, which sets up the remote connector in Claude Desktop on 3P.